**Reaching pipeline data through conversation**

Pipeline, workflow, job and artifact data in CircleCI is normally viewed in the dashboard or retrieved with the CircleCI CLI. A third route is to ask Claude for it in conversation. The link that makes this possible is a remote server, hosted by CircleCI, which connects Claude directly to the user's CI/CD pipelines. It appears on the Claude marketplace under the name CircleCI MCP Server.